`shouldRetryJoin` is a helper in the Zoom plugin's Linux Meeting SDK bot example that takes the `SDKError` from a failed `Join()` call and decides whether to try again. It returns false for three configuration errors, true for two network or server errors, and true for any unknown error, to be safe.

```cpp
bool shouldRetryJoin(SDKError err) {
    switch (err) {
        case SDKERR_WRONG_USAGE:
        case SDKERR_INVALID_PARAMETER:
        case SDKERR_MODULE_LOAD_FAILED:
            return false;  // Configuration errors, don't retry
        case SDKERR_NETWORK_ERROR:
        case SDKERR_SERVICE_FAILED:
            return true;   // Network/server issues, retry
        default:
            return true;   // Unknown error, retry to be safe
    }
}
```